**Worked Example: Three Requests, Three Skills in the Remote.com Plugin**

Suppose a company uses the Remote.com plugin from the Claude marketplace, and three requests come up in Claude Code during one week. Each can be matched to a skill by reading the skill descriptions.

*Monday.* A developer starting an integration asks, "Should this use an API token or OAuth?" That choice is what `remote-api-auth` addresses. The skill distinguishes customer auth (API token) from partner auth (OAuth). It is meant for setting up API access, and it covers authenticating to the Remote.com REST API and getting access tokens for the integration.

*Wednesday.* Now the developer wants the integration to receive events from Remote.com and to verify them on arrival. The match is `remote-api-webhooks`, whose subject is receiving and verifying Remote.com webhooks. Its listed uses include subscribing to events through `POST /v1/webhook-callbacks`, building a receiver, and checking the HMAC (hash-based message authentication code) called `X-Remote-Signature`.

*Friday.* A colleague acting for the employer asks for a payroll report as a CSV file. Here the fitting skill is `remote-reporting`, which creates reports and downloads them via tools for employers. Payroll reports and CSV/XLS/XLSX downloads are both named among its uses, together with the reporting library, the report builder and exporting report data.

Monday's and Wednesday's requests concern code inside an integration, and both went to skills with the `remote-api-` prefix. Friday's request asked for a finished report and went to a skill without that prefix.